An administrator may want new model releases kept out of Claude Code until each one has been listed by name. Version 2.1.283, released September 25, 2026, introduced a managed setting for this purpose. Under it, an entry in the `availableModels` list permits the one model version written in that entry and nothing newer, so later releases remain blocked until someone lists them. The setting is called `availableModelsMatch`, and the value that turns on this behavior is `"exact"`.